Two numbers in Amara's monthly client report refuse to agree. She coordinates reporting at a small agency, and the sales she adds up from each kind of Amazon ad differ from the total that a colleague pulled.

Reconciling such figures is the job of `amazon-ads-attribution-qa`, a skill in the Amazon Ads Optimizer – Automations.app plugin, which is listed in the Claude marketplace on claude.com. According to the listing, the skill reconciles Amazon Ads reported sales and purchases across ad products, totals and attribution definitions. Attribution definitions are the rules for crediting a sale or purchase to an ad. Because the skill works across ad products as well as totals, it addresses the comparison that Amara is stuck on. She obtains it with the plugin's other skills through "Add to Claude" on the marketplace page.